In a landscaping company's Google Cloud project, the model behind the plant-care agent carries a dated ID, `claude-haiku-4-5@20251001`, while the agent's definition says `claude-haiku-4-5`. The developer considers rewriting the agent for that one cloud.

There's no need. When a cloud account has a model under a different ID from the one that a self-hosted Claude Managed Agents server sends, uncomment the `model_id_overrides` lines in that provider's sample settings and map the Claude API ID to the account's ID:

```yaml
inference:
  provider: vertex
  region: us-east5
  project_id: my-project
  model_id_overrides:
    claude-haiku-4-5: claude-haiku-4-5@20251001
```

The `bedrock` and `foundry` samples have the same lines. An override can't be used to swap models: both IDs must name the same model, because the server builds each request for the model that the agent names.